**Schema validation of Claude Code managed settings**

Schema validation applies to each managed settings file, MDM profile, registry value and server-managed payload that Claude Code reads. A failure is handled in two steps. First, Claude Code skips every individual entry it can repair, for example a single invalid permission rule, and issues a warning for each. Second, it drops any value that still fails. The exception is a value belonging to a key that fails closed, which falls back to a restrictive reading instead of being dropped.